**My agent sometimes runs several tools in one go. Is there a TypeScript Agent SDK hook that fires once for the whole group?**

Use `PostToolBatch`. In the TypeScript Agent SDK (`@anthropic-ai/claude-agent-sdk`), this hook fires a single time, after every tool call in a batch has resolved and before the next model request goes out. The callback receives a `PostToolBatchHookInput`, whose `tool_calls` array holds one `PostToolBatchToolCall` object per call. Each object has `tool_name`, `tool_input` and `tool_use_id`. A fourth field, `tool_response`, is optional, so check that it exists before reading it.

```typescript
function summarizeBatch(input: PostToolBatchHookInput) {
  for (const call of input.tool_calls) {
    console.log(call.tool_name, call.tool_use_id, call.tool_response !== undefined);
  }
}
```